**Is `cache_control` a sibling of `tools` or a field inside a tool? I want Claude to cache my tool list and I'd like to see the JSON.**

For caching tool definitions in the Claude API, it goes inside the last tool object, alongside `name`, `description` and `input_schema`:

```json
{
  "tools": [
    {
      "name": "get_weather",
      "description": "Get the current weather in a given location",
      "input_schema": {
        "type": "object",
        "properties": { "location": { "type": "string" } },
        "required": ["location"]
      }
    },
    {
      "name": "get_time",
      "description": "Get the current time in a given time zone",
      "input_schema": {
        "type": "object",
        "properties": { "timezone": { "type": "string" } },
        "required": ["timezone"]
      },
      "cache_control": { "type": "ephemeral" }
    }
  ]
}
```

The marker is a breakpoint. Everything from the first tool through the marked one is cached as the tool-definitions prefix, so `get_weather` is covered without a marker of its own. Modifying any definition later invalidates the entire cache.